**Since the brief-section-drafter skill can pull from research tools, I can treat the citations in its draft as already verified, can't I?**

You can't. The drafting notes template in this skill, part of the litigation-legal plugin in Anthropic's claude-for-legal repository, carries a "Cite check before filing" warning. It says the citations were generated by an AI model and have not been verified against a primary source. The reviewer is told to run every case, statute and regulation through Westlaw, CourtListener or the firm's research platform, checking accuracy, good-law status and subsequent history. The template adds that "Fabricated or misquoted citations in filed briefs have resulted in Rule 11 sanctions."